A freelance web developer who uses Claude Code for three clients at once keeps losing track of which job is running where, and she wonders whether anything has been built for handling several jobs together. On April 14, 2026, Anthropic released a redesign of the Claude Code desktop app with that purpose: helping developers run more Claude Code tasks at once.

The release added a new sidebar for managing multiple sessions, where a session is one running piece of work with Claude. It also introduced a drag-and-drop layout for arranging the workspace, an integrated terminal and a file editor, along with performance and quality-of-life improvements. For the freelancer, each client's job can live in its own session in the sidebar, while the terminal and editor sit in the same window as the conversation.